A new hire on a finance team is adding mappings next to ones a predecessor labelled "21" and "54 - BS", and he is unsure what to call his own. The tres-erp-rule-suggestions skill of the TRES Finance plugin for Claude Code sets one firm limit: ERP rule names must be unique per integration.

Beyond that, the skill tells Claude to follow the organization's existing naming convention if there is one, checking `existing_rules.txt`. Common patterns are by wallet number (`"21"`, `"56 (VERSE)"`, `"54 - BS"`), by purpose (`"Swap Clearing"`, `"Gas Fees"`, `"Staking Rewards"`) and by asset (`"ETH Inventory"`, `"BTC Main Ledger"`). His team's labels follow the wallet-number pattern, so new rules should too. Where no convention exists, the skill says to use descriptive names.